The mastodon-instance-norms-review skill is part of Mastodon Posts Skills - Automations.app, a Claude marketplace plugin made by Automations.app. Its listing says it reviews an organic brand post against the selected Mastodon server, checking whether the post fits that server's local rules, culture and moderation expectations. The review comes before any human publication of the post.